To stop a token intended for some other service from being used against a Model Context Protocol (MCP) server, v2 of the MCP TypeScript SDK matches the token's audience to the server's address. The verifier puts the audience into the `resource` field of the verified `AuthInfo`, and `requireBearerAuth` compares that field with the URL given as its `expectedResource` option, admitting only tokens issued for this server.

```typescript
// In the AuthInfo returned by the verifier:
resource: new URL(claims.aud)

// In the route guard:
requireBearerAuth({ verifier, requiredScopes: ["mcp"], expectedResource: serverUrl });
```